**Briefing: outbound network rules for @Claude sessions**

**Subject.** @Claude, the agent that replies when tagged in a connected chat surface, runs on remote Claude Code sessions. Rules for a session's outbound network access are one of the things carried by identity profiles. This briefing follows the `config-guide` skill of the claude-tag-troubleshoot plugin.

**Where the rules live.** An identity profile is a named, reusable bundle of policy. It exists so that a policy can be written once and reused in many places, and network rules travel with the rest of that bundle.

**What a rule is.** Each rule is an allow or deny entry for outbound network access. Matching is done on host, path, and port, and the entries are ordered.

**Which profiles contribute.** Profiles are bound to scopes, namely the organization, a workspace agent scope, or a channel agent scope. When a session starts, all profiles bound to any scope in its resolution chain are applied additively. The rules in force for a session can therefore come from several profiles at once.

**How a request is decided.** If several profiles apply to the same session, their rules are merged into one ordered list. For each request, the first rule that matches wins. When an allow entry and a deny entry both match the same request, the one that stands earlier in the merged list decides the outcome.